A status board at a robotics lab shows "last refreshed" for each repository-backed collection of Claude plugins. It displayed a recent time on a morning when the pull from Git had actually failed.

The board reads `last_sync_ended_at` from the plugin marketplace object in the Claude Enterprise Plugins API. That field is when the most recent synchronization attempt finished, whatever its outcome, so a failed attempt sets it too. The outcome is in a separate field, `sync_status`, and the board should show both.

Two other cases need handling. For a connected repository that has not synchronized yet, `last_sync_ended_at` is the time the marketplace was created. For a marketplace that is not synchronized, it is `null`, and the board can leave that cell blank.